`roi-attribution` is a skill in the Common Room plugin for Claude that begins by agreeing the user's definitions of pipeline, won and "touched." Only then does it count Salesforce outcomes and attribute them to rep activity, by account or by contact. The skill is meant to label correlation honestly, and it can save the attributed accounts as a segment. It needs Salesforce opportunities mapped into Common Room.